# How to list four organization-wide setting changes from the compliance feed

This procedure uses the Claude API endpoint `GET /v1/compliance/activities` to find changes to Claude Code retention, the compliance API, connector restrictions and Cowork.

**1. Filter by type.** Pass each type in `activity_types[]`. This parameter cannot be combined with `exclude_activity_types[]`.

```
GET /v1/compliance/activities?activity_types[]=org_claude_code_zero_data_retention_disabled&activity_types[]=org_compliance_api_settings_updated&activity_types[]=org_connector_domain_guard_updated&activity_types[]=org_cowork_disabled
```

**2. Page to the end.** A page can hold fewer than `limit` activities while `has_more` is `true`, so continue until `has_more` is `false`.

**3. Interpret each record in `data` by its `type`.**

- `org_claude_code_zero_data_retention_disabled`: a primary owner disabled zero data retention for Claude Code. The organization's data retention settings then govern how Claude Code content is retained. The object name is `OrgClaudeCodeZeroDataRetentionDisabled`.
- `org_compliance_api_settings_updated`: the organization's compliance API settings were updated. Read `compliance_api_enabled` for the compliance API and `compliance_api_logging_enabled` for compliance activity logging. Both give the state after the update, and both are optional booleans that may be null. The object name is `OrgComplianceAPISettingsUpdated`.
- `org_connector_domain_guard_updated`: an Enterprise admin changed whether connectors are restricted to verified domains. The record includes the boolean `enforced`. The object name is `OrgConnectorDomainGuardUpdated`.
- `org_cowork_disabled`: Cowork was disabled for the organization. The object name is `OrgCoworkDisabled`.

**4. Add who and when.** All four types carry `actor`, along with the optional `id`, `created_at`, `organization_id` and `organization_uuid`, which are enough to turn each record into one line of a change list.